# How a platform tracks customer status in Enterprise Frontier Safeguards

A platform that offers Enterprise Frontier Safeguards (EFS) to its customers on Claude Platform has two ways to follow each customer's standing. One is a field, `programs.efs`, on the customer's user profile. The other is a webhook event, `user_profile.program_status_updated`. The field holds the state, and the event prompts the platform to look at it.

## The field

Retrieving one user profile with `GET /v1/user_profiles/{id}` returns the customer's status in `programs.efs`. The C# and Go SDKs spell it `Programs.Efs`, and the API reference describes it as `user_profile_efs_program` on `user_profiles`.

The object has two levels. At the top, `status` takes one of three values: `pending`, `active`, or `rejected`. Below it, `features` says what the approval covers, and every feature has a `status` of its own that is either `active` or `inactive`. An approved profile looks like this:

```json
{
  "status": "active",
  "features": {
    "data_retention_exemption": { "status": "active" },
    "cmek": { "status": "active" },
    "storage": { "status": "active" },
    "human_review_exemption": { "status": "active" }
  }
}
```

## The event

When a `user_profile.program_status_updated` event arrives, the customer's EFS status might have changed. Anthropic sends one, for example, when it grants approval, when it withdraws approval, when a feature turns `inactive`, or after the platform ends EFS for a customer. No status travels in the event. Its `data.user_profile_id` identifies the profile, and the platform retrieves that profile to learn the current values.